A ticketing company already lets Claude reach its event-seating MCP server from claude.ai, and now wants a second deployment. The engineer is about to ask the Owner to repeat everything from scratch under a new name.

An existing MCP tunnel in Claude Enterprise can have another install. The Owner opens that tunnel's page in place of clicking **Create tunnel**, then creates a new connect token and names it for this install. The engineer uses the same tunnel ID and domain.

A different procedure applies to a narrower need. If the company only wants one more host beside a running Docker Compose install, the engineer follows Add a host instead of the full setup. That procedure copies the first host's files, which also means the forward proxy setup can be skipped.